Two kinds of conflict of interest get different wording in one sample policy for clinical trials. An actual conflict, held by anyone with a role in a trial's design, conduct, analysis, publication or any other aspect, will be disclosed and managed. A perceived conflict has to be managed in a manner that suits the person's participation in designing and conducting the trial. The stated reason is that independence from actual or perceived influence, such as the pharmaceutical industry's, is critical. This is the customizable example text of 10.1.12 Conflict of Interest Policy in the clinical trial protocol template of Anthropic's anthropics/healthcare repository.